**Q: AADSTS50011 on sign-in to the Microsoft 365 connector in Claude Desktop. I added the redirect URI under Web like I always do. What's wrong?**

The **Web** platform is the problem. For the Microsoft 365 connector in Claude for Government, redirect URIs belong under **Mobile and desktop applications** in the Microsoft Entra app registration. `AADSTS50011` has three possible causes: a required redirect URI is missing from the registration, it was typed with a different value, or it was placed under **Web**. The error text helps you here, because it names the URI that Claude Desktop sent. Compare that value with the redirect URIs the connector setup calls for and with what is on the registration, then add or correct it under **Mobile and desktop applications**.